Reviewing third-party servers for an internal AI client, security analyst Owen spots one that can ask the client to run prompts through its language model and return the output. He wants to know how seriously to weigh that ability. It is Sampling (`sampling/createMessage`) in the Model Context Protocol (MCP), which a client declares through `ClientCapabilities.sampling`.

SEP-2577, the MCP proposal created on 2026-04-14, called Sampling the most security-sensitive of the three features it deprecated, ahead of Roots and Logging. Because Sampling lets servers request LLM completions through the client, it creates attack surface for prompt injection and data exfiltration, and removing it reduces that risk. Deprecation alone does not close the gap, since Sampling keeps working identically during the deprecation period. Owen ranks this server for close review and flags its dependence on a deprecated feature.